**Additional allowed domains and the Cowork monitoring collector**

The **Additional allowed domains** field in **Organization settings > Capabilities** needs no entry for the OpenTelemetry collector that receives Cowork monitoring events. If sessions run in the Cowork VM and the organization restricts network egress, Cowork adds the collector's hostname to the session's allowlist on its own. Cowork monitoring is available on Team and Enterprise plans.